**Worked example: a first session through the Anthropic git proxy**

Priya is trying a Claude Code self-hosted environment, a public beta feature of Team and Enterprise plans. Her application repository is on github.com and includes a private submodule from a second github.com repository. She wants the Anthropic git proxy, in which Anthropic serves git for the runner's sessions.

On the runner host she opens a shell as a dedicated user rather than her own, because the proxy flag deletes and replaces the global git config of whichever user runs the process. She fills in the two placeholders and starts a runner locked to her account:

```bash
claude self-hosted-runner --environment-secret-file '/etc/claude/environment-secret' --base-dir '<writable-dir>' --lock-to-account '<your-email>' --use-anthropic-git-proxy
```

Her first session doesn't start. She has never connected GitHub, and on a runner with the proxy, a user session with a repository requires its creator's own GitHub connection. She connects her account and creates a new session.

This time the application is cloned, but the submodule can't be fetched. Anthropic supplies credentials only for repositories that are part of the session, even when another repository is on the same host. A dependency fetched with git by a package manager, or a plugin marketplace in a separate repository, would hit the same limit. Priya creates the session again with both repositories added. She adds both to her cloud scheduled task too, since each run of that task is a session with the task's repositories.

The session pushes its working branch successfully. A later attempt to push a release tag fails, because the proxy allows branch pushes only and rejects other kinds of refs. A push that deletes a branch would fail as well.